The **Microsoft 365** template under **Remote templates** adds the remote Microsoft 365 connector to Claude Desktop on 3P, and it is available in two places. In the Enterprise Admin Console, an administrator goes to **Organization settings > Desktop 3P > Connectors** and selects **Add** under **Managed MCP servers**; selecting **Save changes** then deploys the configuration. In the in-app configuration window, the path is **Connectors** and **Add server**. After **Save Changes** there, the administrator still has to deploy the configuration through a device-management tool.